An engineering manager is about to archive a dozen old repositories. She already knows that her team has connected GitHub content to their Claude chats, but not which repositories are involved.

The detail she needs is `resource_descriptor` in the Claude Compliance API activity feed, served at GET `/v1/compliance/activities`. It appears on two activity types about sync sources, the connections that sync external content into Claude chats: `claude_chat_sync_source_created` and `claude_chat_sync_source_updated`. The field is a short identifier whose form depends on the provider. For GitHub it looks like `owner/repo`, and for Google Drive it is a file ID.

On the created activity it identifies the resource that was connected. On the updated activity it identifies the resource as it stands after the update. Because `resource_descriptor` is optional and nullable, some activities may not name a resource at all.